When the GitHub App begins reaching a new repository in an organization next month, a Claude Tag Bundle can cover it with no edit to its list. One entry names all the repositories that the App reaches in a GitHub organization, now and later. It is valid for write access only, so it can't grant read-only access across an organization. In the beta Claude Tag API (Claude Enterprise organizations only), that entry is `owner/*`, for example `acme/*`.